**Returning a Claude Enterprise member to an inherited spend limit**

A member of a Claude Enterprise organization who has a per-user override goes back to any inherited spend limit at that period when the override is deleted. The Claude API operation that does this is Delete Spend Limit, a beta organization endpoint called as `DELETE /v1/organizations/spend_limits/{spend_limit_id}`. Three kinds of Enterprise rows are out of its reach: seat-tier rows, group rows and organization-level rows cannot be removed through it.